**Large, repeated requests about the same document**

Suppose an app answers customers' questions about a long product manual and attaches that manual as base64 every time. The manual never changes between requests, yet each request is large, slower to reach the Claude API, and closer to the API's request size limit. Uploading the manual once and sending a short file ID in its place fixes the size problem, and the Files API is the Claude API feature for doing so. An employee handbook PDF is the same kind of case. Token billing does not drop, because the manual is still counted as input tokens for each question.